**Q: New to this. What buckets does Anthropic's `/ip-legal:oss-review` put licenses into, and what happens when it can't tell what license a package has?**

There are six categories in the `oss-review` skill of the `ip-legal` plugin (from the anthropics/claude-for-legal repository): permissive, weak copyleft, strong copyleft, public domain, non-OSI, and unknown. Non-OSI covers source-available licenses such as SSPL and BUSL, which the skill says are not open source. Every package gets sorted into one of the six. A package that lands in the unknown category is not treated as permissive by default. The skill tells Claude to flag it as "needs review," and license-unknown packages go to an attorney before the dependency ships or the code is released.